**Q: Everything in my MCP tunnel stack appears healthy, yet every request from Claude Enterprise fails since I deployed a certificate I issued. How can both be true?**

An untrusted server certificate produces exactly this pattern. The tunnel's proxy can't detect a certificate that the tunnel doesn't trust, so the stack looks healthy while each request fails. A healthy-looking stack is therefore no evidence that your certificate is accepted.

That blind spot is the reason to check every server certificate you issue before deploying it. The check has two parts. First, an Owner confirms that your certificate authority (CA) is active under **Certificates** on the tunnel's page in claude.ai. Second, you use OpenSSL 3 to verify trust, hostnames and the matching key. Run both parts against the certificate you deployed.